Included usage comes first on a Claude Pro, Max, Ultra, or Team plan, and prepaying for extra credit changes nothing about how it works. A Pro subscriber who stays within the plan's limits spends none of the prepaid amount. Only once those limits are exceeded and usage credits take over does spending begin to come out of a usage bundle.